Getting tool calls whose names and inputs conform to the declared definitions is possible for most tools in a Claude API request, though not for `mcp_toolset`, the wait tool, or the computer use and browser use toolsets (`computer_toolset_20260801`, `browser_toolset_20260801`). A user-defined tool must also give up programmatic tool calling to get it, since it can't name a code execution caller in `allowed_callers` at the same time. The feature is strict tool use, and the property to add to the definition is `strict`:

```json
"strict": true
```